**`AnthropicServiceException` and `AnthropicApiException` in C# SDK 13.5.0**

`AnthropicServiceException` gained five properties in version 13.5.0 (2026-11-04) of the Anthropic C# SDK: `Body`, `Type`, `ApiMessage`, `ErrorCode` and `Details`. `AnthropicApiException` gained two, `RequestID` and `WorkspaceID`. The release also introduced exception classes for HTTP statuses and for API error codes. On the API side, 13.5.0 added error details types, new error type values, and an `ids` filter on the method that lists workspaces.